**Q: For a big migration, I'd like to agree on the approach with Claude Code before it runs unattended in the cloud. What workflow fits?**

Plan locally, then execute in the cloud. Start Claude Code in plan mode, where Claude reads files, runs commands to explore, and proposes a plan before starting the work:

```bash
claude --permission-mode plan
```

When you're satisfied, save the plan to the repo, commit it, and push. The push matters because the cloud VM clones the repository and needs the plan to be in it. Then start a cloud session for autonomous execution:

```bash
claude --cloud "Execute the migration plan in docs/migration-plan.md"
```